**`CHROME_PATH` in Claude Code cloud sessions**

`CHROME_PATH` is an environment variable that is already set in Claude Code cloud sessions. Its value is `/usr/bin/google-chrome`, the location of the pre-installed browser, Chrome for Testing. Because Claude runs the commands on the session VM, you can confirm the value by asking Claude to print it:

```bash
echo $CHROME_PATH
```